**`updated_fields` on a telemetry destination update**

`updated_fields` is an optional array of strings in the `platform_telemetry_destination_updated` activity of Anthropic's Compliance API (`GET /v1/compliance/activities`). It names the configuration fields whose value changed, such as `"endpoint_url"`, `"headers"` or `"state"`, and lists `"traces"` when any setting for traces changed. Header names and values are never included. The activity records previous and current values only for the endpoint URL, the traces URL, the content mode and the workspaces type.

```json
{
  "type": "platform_telemetry_destination_updated",
  "telemetry_destination_id": "tdst_01HX...",
  "updated_fields": ["headers", "state"]
}
```